An enterprise admin whose Claude for Office add-in deployment misbehaves may face several different problems: stale config after updating the manifest, a "Connection failed" screen, no add-in appearing in Excel or PowerPoint, or a sign-in popup that loops or fails, which points to admin consent. The admin may also want to sideload a manifest for local testing or open browser devtools. Sorting these cases is the job of the `debug` command in the claude-for-msft-365-install plugin, kept in Anthropic's anthropics/financial-services repository, which instructs Claude to ask what's wrong before choosing a route.